**Choosing how to give the MCP Inspector its servers**

Where an MCP (Model Context Protocol) server's definition lives decides which command to type. To try a freshly built stdio server once, append its command as an ad-hoc server: `npx @modelcontextprotocol/inspector node build/index.js`. When the servers are listed in a catalog file, point to that file with `npx @modelcontextprotocol/inspector --catalog ./mcp.json`. Someone who prefers to enter servers by hand in the interface runs plain `npx @modelcontextprotocol/inspector`. All three commands open the same thing, the MCP Inspector web client.